**Q: In the commerce-agents reference agents, who is memory keyed to, and how do I expire or delete it?**

The memory subject in anthropics/commerce-agents is the shopper's `user_id` or the operation's `merchant_id`, determined by `memory_subject` in each role's `executor.py`. Four controls hold on every execution path without changing prompt or tool bytes: `memory_retention_days` (applied by `with_retention`), `MemoryStore.delete_fact`, `MemoryStore.clear` and `enable_memory`. The examples expose read and delete routes for memory through `install_memory_routes` in `examples/demo_common/memory.py`. The commerce-trust-safety skill says that `clear` belongs in account deletion.